Conversational applications and document analysis workflows send Claude the same content extremely frequently, whether it is an earlier message in a chat or a document under repeated study. This repetition matters because Claude can reuse saved processing only for content that exactly matches what it saw before. Text that merely resembles the earlier input does not qualify. The exact-match requirement is one of the main limitations of prompt caching.